**If I override one Claude Tag setting on a Slack channel, does it stop inheriting the rest from its workspace?**

No. Inheritance in the Claude Tag API (beta, Claude Enterprise only) is worked out for each setting on its own, so one override doesn't detach the channel from its workspace. Suppose a workspace turns Claude off and sets a model. You can turn Claude on in a single channel with this update:

```json
{"settings": {"enabled": true}}
```

Claude is then on in that channel, and the channel still inherits the workspace's model as long as it stores no `model` itself. You don't need to copy the workspace's model onto the channel.